**What link gets web users over to our connector?**

*Most people start on our website and use the Claude sign-in button there. Afterwards they don't find our connector in Claude. What should we show them?*

That's expected: signing in to your product with Claude, a beta service, doesn't add your connector to Claude. To help people add it, place a **Connect to Claude** button on the page that follows sign-in, and point it at your listing URL:

```text
https://claude.ai/directory/connectors/SLUG
```

Swap `SLUG` for the slug of your own connector listing.